**`dream_id` path parameter**

`dream_id` is the path parameter of the Claude API's Get a Dream endpoint, `GET /v1/dreams/{dream_id}`. It is a string, and it holds the ID of the dream to fetch. Dream IDs have the form `drm_...`. A dream is an asynchronous job that reads a memory store and past sessions and writes a reorganized version of that store. The Dreams API that defines this parameter is in research preview.